**The `system` field for format and directness**

The `system` field of a Claude Messages API request holds the system prompt, and it takes over two jobs of a prefill (a developer-written last `assistant` message). It can describe an output format other than schema-bound JSON, and it can ask for a direct answer with no preamble. `messages` then ends with a `user` message. A prefill fixes the opening of a response, but an instruction offers no such guarantee, so inspect the text in code. In Python:

```python
message = anthropic.Anthropic().messages.create(
    model="claude-opus-5-6",
    max_tokens=1024,
    system="Answer directly, with no preamble, as a numbered list.",
    messages=[{"role": "user", "content": "Name three primary colors."}],
)
```